**Q: Just checking: the last step of initiating-coverage hands me a single Word file and nothing else?**

Correct. Task 5 (Report Assembly) of the initiating-coverage skill, in the equity-research plugin of Anthropic's anthropics/financial-services repository, delivers exactly one file, the equity research initiation report. Its name follows this pattern:

```
[Company]_Initiation_Report_[Date].docx
```

The skill tells Claude to deliver only this DOCX, with no executive summaries, no "highlights" documents and no extra files. The report does have a summary inside it, since page 1 is the Investment Summary in INITIATING COVERAGE format.